A logistics company's Java service has pinned an old `anthropic-java` dependency for a long time. Now a developer there wants an agent's tool calls to be able to wait for a dispatcher's sign-off, and checks whether the pinned release is enough. The fitting feature is the `auto` permission policy of Claude Managed Agents (under `client.beta()`), which lets a call pause for approval. It requires Java SDK version 2.63.0 or later, so an earlier pin has to be raised first. Version 3.24.0 satisfies the requirement:

```xml
<dependency>
    <groupId>com.anthropic</groupId>
    <artifactId>anthropic-java</artifactId>
    <version>3.24.0</version>
</dependency>
```

After upgrading, set the policy in the agent toolset's default settings:

```java
.defaultConfig(BetaManagedAgentsAgentToolsetDefaultConfigParams.builder()
    .permissionPolicy(BetaManagedAgentsAutoPolicy.builder().build())
    .build())
```

This call belongs on the `BetaManagedAgentsAgentToolset20260401Params` builder that is passed to `.addTool(...)`.